No inquiry is reported as answered or booked before the business owner has approved it. Approval comes in batches through one of two phrases, "send the qualified ones" or "send all." In a made-up overnight example with five drafts waiting, the first phrase would send the first three, leaving the unclear and out-of-scope drafts unsent. This approval step is part of the scheduled-run digest in the speed-to-lead skill of Anthropic's Small Business plugin.